To give users of Claude Desktop on third-party (3P) slide decks without designs, an administrator who manages the app through MDM or a bootstrap server omits the Design key and sends these two:

```json
{
  "artifactsEnabled": true,
  "artifactsSlidesEnabled": true
}
```

Adding `"artifactsDesignEnabled": true` enables Design as well, and dropping the Slides key from that set of three leaves Design alone. Neither feature key has an effect unless its parent key, `artifactsEnabled`, is set to `true`.